**Too short, too broad or not ASCII**

Three kinds of names fall short of what a web tool list in Claude Managed Agents requires. A one-word name like `intranet` has only a single label. A value like `com`, `gov.uk` or `co.uk` is just a top-level domain or registry suffix. Both kinds must give way to a complete domain, for example `example.co.uk`. The third kind is an internationalized name with non-ASCII characters. When configuring `web_search` or `web_fetch` under the `managed-agents-2026-04-01` beta header, such a name is entered in its Punycode spelling, the `xn--` form.